**Choosing an MCP protocol version before sending other requests**

A Model Context Protocol (MCP) client may prefer to settle on a protocol version first instead of waiting for a version error. For that it needs to know which versions the server supports. MCP `2026-07-28` provides this in one request, along with the server's capabilities and identity, through the RPC named `server/discover`. The RPC is mandatory in the protocol, while a client remains free to skip calling it.